**What turns repo content into an environment or a skill**

An environment for Managed Agents is written down as the same body that would create it, stored as YAML. One example sets `name: summarizer-env` and `config: {type: cloud, networking: {type: limited, allow_package_managers: true}}`, saved as `environments/cloud.yaml`. A skill is identified by structure instead: a directory such as `skills/pr-summary/` qualifies once `SKILL.md` sits at its root. Both conventions belong to `ant apply`, which syncs such definitions to the Claude API and requires Anthropic's `ant` CLI 2.18.0 or newer.